`{"type": "adaptive"}` as the value of `thinking` selects adaptive thinking in the Claude API, and leaving `thinking` out of the request does the same on Claude Opus 5, Claude Sonnet 5.5, and Claude Haiku 5.5. On these models a request that wants `xhigh` or `max` effort has to use it. With thinking off, they allow nothing above `high`, and a higher level returns a 400 `invalid_request_error`. These fields request `max` effort correctly:

```json
{
  "thinking": {"type": "adaptive"},
  "output_config": {"effort": "max"}
}
```